The chain-seams guide in Anthropic's Small Business plugin observes that no skill had a time-zone rule of its own, although briefs, invites and reminders all print times. It illustrates the risk with one calendar: every event carried an offset of -04:00 (Eastern), each event's `timeZone` field said America/Los_Angeles, and the calendar's default zone was America/New_York, while the business was in Portland. A brief printing the wall-clock time would be three hours wrong.